**Q: Can I tell Claude to buy or sell shares for me through Invezgo?**

No. All tools of the Invezgo connector, which links Claude to Indonesia Stock Exchange (IDX) data and to your Invezgo account, are read-only. Its Claude marketplace listing states the limit this way: "The connector never places orders, moves funds, or changes your account." Claude can use Invezgo to retrieve market data such as an order book and to read your portfolio or watchlists. Submitting a trade, transferring money and altering anything in the account are all outside what the connector does, according to that listing.